Good news with no explanation arrives at a ski resort's trip-planning chatbot, which runs on Claude. An edit was supposed to save money by cutting the number of weather-tool calls. The run is cheaper and quality holds, yet the tool is called as often as before. The product manager says cheaper is cheaper.

An eval-driven cost-reduction search rejects this change. Its mechanism gate requires the predicted cause of a saving to show up in the measurements. A cost win through some other mechanism is an unexplained confound: something besides the intended effect moved the bill, and such a win will not survive contact with production.

Adoption needs all three pre-registered gates, which are quality band, cost margin and mechanism. With mechanism failed, the developer records a rejection and keeps the incumbent prompt, the one already in use.